Ravi spent weeks tuning the instructions behind his Claude-based recipe assistant. Worried that a curious user might coax the assistant into repeating them, he plans to add several paragraphs of defensive rules.

What he is considering is protection against prompt leaks, and it involves a trade-off. A reference answer in the July 2024 Claude Cookbook guide to retrieval augmented generation (RAG) named two factors to weigh. One is the risk of a leak, meaning the exposure of sensitive information held in the prompt. The other is the impact on model performance from the complexity that leak protection adds.

Before writing the extra rules, Ravi should look at what in his prompt is actually sensitive and how much a leak would matter. He then balances that risk against keeping the assistant's performance intact under a more complex prompt.